Five drafts went in and one file came out. A theater company's grant of shared-drive space holds season brochures that Claude revised repeatedly in a claude.ai chat, but the Python exporter names each saved file after the document's ID, so every revision overwrites the previous one.

In the Compliance API's Get chat messages response, these versioned documents are artifacts. One can be revised across several assistant turns of the same chat, and each revision appears under the same `id` with a new `version_id`. Content is downloaded by passing `version_id`, not `id`, to the artifact content endpoint. Grouping preserves the history:

```python
history = {}
for msg in chat["chat_messages"]:
    for a in msg.get("artifacts") or []:
        history.setdefault(a["id"], []).append(a["version_id"])
```

Each `version_id` then gets its own file. The endpoints are open to Claude Enterprise organizations using a Compliance Access Key with `read:compliance_user_data`.